Hannah is a product designer on a team shipping an AI agent. She reads complaints from unhappy users every week, but they rarely change what the engineers work on next. She wonders whether anyone has tied that kind of feedback into how an agent gets improved.

Descript reports that it did. In the description of its Code w/ Claude 2026 session "Evals for subjective, stateful agents," Descript says its rubric-driven, replayable eval system (tests that score the agent against set criteria and can be run again) "evolved into dev flywheel powered by real user dissatisfaction signals." A flywheel here is a development cycle that keeps itself turning. By Descript's account, the input that drives the cycle is evidence that real users were dissatisfied, and the system itself was built from real user projects.